Sidekick is the personal assistant in monday, the AI workspace sold through the Claude Marketplace. monday's listing says Sidekick knows what the user is working on and helps the user get it done. The listing introduces the feature with the line "Get a personal assistant for every task."